On Docker Compose, the number of edits needed to give a Claude Enterprise MCP tunnel a forward proxy address depends on whether you removed a service. The line to add in `docker-compose.yaml` looks like this:

```yaml
HTTPS_PROXY: http://proxy.example.corp:3128
```

One edit places it under the existing `environment` key of `tunnel-client`. A second edit creates an `environment` key in `setup` and places it there. Installs that deleted `setup` to use their own server certificate make only the first edit.